`FoundryBackend` is the `Backend` implementation that lets the Anthropic Java SDK work with Microsoft Foundry. It is published in `com.anthropic:anthropic-java-foundry`, an add-on installed alongside `anthropic-java` at the same version. Two entry points create it: `FoundryBackend.fromEnv()` and `FoundryBackend.builder()`. The resulting object is handed to the client builder with `.backend()`.

```java
AnthropicClient client = AnthropicOkHttpClient.builder()
    .backend(FoundryBackend.fromEnv())
    .build();
```